**Symlink handling in the browser toolset's file policy: can I trust it everywhere, or only in places?**

Only in places. The file policy shipped with the browser toolset in the Python and TypeScript SDKs (beta) involves two different checks.

The first applies to each upload. The SDK resolves the path, follows symlinks, and refuses the upload if the result lies outside the upload roots, the directories you allow uploads from. A link pointing out of the root is caught here.

The second applies to your directory layout. The policy raises a configuration error if the download directory is an upload root, sits inside one, or contains one. This check can miss a symlink. You have to make sure yourself that no link makes the two directories identical or nests one within the other.